# How to receive your first Claude Managed Agents webhook in Python

Claude Managed Agents can notify your server of major state changes, such as a session going idle, so that you don't have to poll. Webhooks are in beta on the Claude API and Claude Platform on AWS (beta header `managed-agents-2026-04-01`).

**1. Register the endpoint.** Open the Webhooks page of the Claude Console at `platform.claude.com/settings/webhooks?workspace=default`. An endpoint belongs to exactly one workspace, so select the right one in the workspace picker. Supply an HTTPS URL on port 443 with a publicly resolvable hostname, and choose the event types to receive.

**2. Save the signing secret.** Creating the endpoint generates a 32-byte secret that starts with `whsec_`. It is displayed a single time. Store it securely and set it as the environment variable `ANTHROPIC_WEBHOOK_SIGNING_KEY`.

**3. Install the Python SDK's webhook extra.**

```bash
pip install "anthropic[webhooks]"
```

**4. Verify each delivery.** Requests arrive with three headers: `webhook-id`, `webhook-timestamp` and `webhook-signature`. The `unwrap()` helper checks the signature and parses the event in one call. It raises when the signature is invalid or the payload is more than 5 minutes old.

```python
from flask import Flask, request
import anthropic
import standardwebhooks

client = anthropic.Anthropic()  # reads ANTHROPIC_WEBHOOK_SIGNING_KEY from env
app = Flask(__name__)


@app.route("/webhook", methods=["POST"])
def webhook():
    try:
        event = client.beta.webhooks.unwrap(
            request.get_data(as_text=True),
            headers=dict(request.headers),
        )
    except standardwebhooks.WebhookVerificationError:
        return "invalid signature", 400

    if event.data.type == "session.status_idled":
        print("session idled:", event.data.id)

    return "", 200
```

Other SDKs offer the same helper, named `Unwrap()` in Go and `verify()` in Rust. C# is the one SDK without it.